Super Teacher's content creators are former elementary school teachers, and founder Tim Novikoff said Claude changes how they spend their time. In Anthropic's case study of the AI tutoring platform, he explained that they can concentrate on the most fulfilling aspects of their jobs rather than routine tasks, enhancing AI-generated content with "vibrant graphics, music, sound effects, and age-appropriate humor." Novikoff also said that Claude lets the company's engineers focus on high-level development.